**Is there something in the Claude marketplace that can turn a YouTube video into text? I'd rather not pay for a transcription API.**

Yes. YouTube Transcriber is a plugin listed in the Claude marketplace at claude.com/marketplace/plugins/youtube-transcriber. It transcribes YouTube videos, and it handles playlists as well as single videos. The method it uses is browser-based caption extraction, meaning the text comes from the captions, pulled through the browser. On the question of cost, the plugin's listing describes it as free, with no API key needed, so by that description there is no paid transcription API to sign up for. The listing page has an "Add to Claude" link for adding the plugin.